**Matching the check to the kind of action**

Each type of agent action has a corresponding way for Claude to observe it. For a file, Claude reads the contents before changing anything. After interacting with a user interface, it takes a screenshot. When it calls an API, it checks that the response holds the expected data, and when it generates content, it validates that content against the requirements. These checks are practical forms of environment inspection for Claude agents.